**Decision guide: common forks when running the math-olympiad skill**

These choices come up when operating the Math Olympiad Solver from the math-olympiad plugin in anthropics/claude-plugins-official. Deep mode, mentioned below, is the skill's single untimed agent used after the standard workflow abstains.

**Which settings fit the model?** Consult `references/model_tier_defaults.md`. Haiku runs 8 solvers and 3 verify passes, abstains after 2 revise fails and skips presentation. Sonnet runs 4 solvers and 5 verify passes, abstains after 3 revise fails and does the presentation pass. Opus runs 3 solvers with 5 verify passes plus a full pattern sweep, abstains after 4 revise fails and produces 2 presentation drafts, picking the cleaner. Weaker models thus get more parallel attempts and quicker abstention, while stronger ones get deeper verification and more presentation work.

**One case of a proof is still open. Does it need heavy computation?** Not in the skill's archetypal deep-mode success, where an agent is handed the proven-so-far state plus the open case and spots a 3-line argument hidden by the case split, often in under 10 minutes with almost no computation. Sustained attention is the purpose of the mode.

**A sequence grows doubly-exponentially. Should a term be computed exactly?** Never. The skill cites A6's recurrence b_{n+1}=2b_n²+b_n+1 and says b_99 has roughly 10^{2^98} digits. Work in ℤ/2^m, follow only the valuation v_p(·), or prove the recursion modulo the quantity of interest.

**May the orchestrator search the web to assist or to confirm an answer?** No. The orchestrator, the agent coordinating the run, must not web-search the problem for the deep agent's benefit or fetch an AoPS thread to check the result. The skill says this contaminates its output and misrepresents its capability.